Noor's laptop has a Claude Code plugin that an administrator installed, plus others she added for herself or for one project. She wants to bring the admin-installed one up to date and doesn't know how to point at it.

`claude plugin update` takes `-s, --scope <scope>` with four values: `user`, `project`, `local`, or `managed`. The `managed` scope covers admin-installed plugins and is the one scope you can update but not install to.

```bash
claude plugin update formatter@my-marketplace --scope managed
```

When `--scope` is omitted, the scope is auto-detected: the command updates the most specific scope where the plugin is installed for the current project, checking local, project, user, then managed. Before Claude Code v2.1.281, omitting the flag meant `user`, so a plugin installed only at project or local scope failed with `Plugin "<name>" is not installed at scope user`. On those versions, pass `--scope`.